Someone in Claude for Government who needs a poster, a mockup, a web page, or a slide deck can ask Claude for it in Claude Desktop. The result appears next to the conversation, where the person and Claude are each able to make edits. This capability is named Design and Slides. It is in beta, works from Claude Desktop 6.6395.0 onward, and is available only after administrators have switched it on.